**Disconnect** and **Remove** are two actions on the Google Drive connector's page in Claude, reached by selecting **Google Drive** at claude.ai/customize/connectors/yours. **Disconnect**, found on the page or in its three-dot menu, signs Claude out of Google; to sign in later, connect Google Drive again. **Remove**, found in the three-dot menu, takes the connector off your account.